Midway through describing a rent dispute, a client adds that the landlord said he would call ICE. The student wonders whether this is still only a housing matter. Step 3 of the `/legal-clinic:client-intake` workflow in Anthropic's legal-clinic plugin (anthropics/claude-for-legal) is cross-practice-area issue spotting, and it treats that remark as flagging housing, immigration and a possible retaliation claim.

The step lists four other cues to listen for while the practice-area template runs. Worry about immigration status flags an immigration issue, even in a housing intake. A partner's threatening behavior flags domestic violence, family law or a protective order, even in a consumer intake. Being unable to work because of an injury flags a possible benefits or disability claim. Money taken from a paycheck flags garnishment, an overlap of consumer and employment matters.